# Why MCP does not hand every client a refresh token

The Model Context Protocol (MCP) bases its authorization on OAuth 2.1. In that system an Authorization Server may give a client a refresh token, a long-lived credential that spares the user frequent re-authentication. SEP-2207, "OIDC-Flavored Refresh Token Guidance" (created 2026-02-04, status Final), explains why issuing one to every client was judged a poor default. The SEP is kept as a historical record of the accepted design, and the current MCP specification holds the authoritative requirements.

The argument begins with registration. OAuth 2.1 requires clients to register the grant types they support, so the Authorization Server has a declared list to consult. When a client does not support the `refresh_token` grant, one of two things is true: it cannot store refresh tokens securely, or it has no mechanism for using them.

Either way, a refresh token sent to that client brings cost without benefit. The Authorization Server spends resources tracking a token that will never be used, and the token may become a security risk if it leaks.

The authors did consider the simplest policy, which is to always issue refresh tokens. They rejected it because it disregards both what the client is capable of and the security policies of the Authorization Server.

SEP-2207 credits the chosen approach with two security benefits. First, withholding refresh tokens from clients that don't advertise support lowers the chance that long-lived tokens end up stored insecurely. Second, a risk-based assessment step leaves Authorization Servers the flexibility to implement additional security controls, which the SEP describes as defense in depth.